A developer who would rather not choose a fallback model can leave the choice to the Claude API. In this beta arrangement, a decline is re-served inside the same call by the model recommended for its category. Categories with no recommended fallback keep their refusal. Documentation covers just the Claude API and Claude Models on Google Cloud (Anthropic managed). The API calls this the `"default"` form, and a `client.Beta.Messages` request in the Anthropic C# SDK expresses it as `new Default()`.

```csharp
Betas = ["server-side-fallback-2026-07-01"],
Fallbacks = new Default(),
```